A failed turn does not have to end a Claude Managed Agents session (beta, Claude API). When the turn is dead but the session goes back to idle and accepts a new prompt, the `session.error` event shows a `retry_status` of type `exhausted`. Any user messages still unread by the agent remain in the queue for a later turn. One exception concerns sessions that have `async_tools` enabled: they can remain `running`, and no time limit applies. Prompting such a session before it idles is allowed, with the warning that open tool calls can be ended by it.